**Remove Slack Channel does not keep Claude out**

Remove Slack Channel, `DELETE /v1/organizations/claude_tag/slack_channels/{id}` in Anthropic's beta API for Claude Tag, is not a way to keep Claude out of a Slack channel. The removal deletes all of the channel's stored settings, and its own `enabled: false` is one of them. With that value gone, the channel inherits again. Claude's next use of the channel can then set it up anew, with a new identifier.